**Telling the Claude API which memory store to delete**

A memory store ID looks like `memstore_...`, and a deletion request carries that ID as a string at the end of the URL. In the beta Claude API call `DELETE /v1/memory_stores/{memory_store_id}`, this slot is the single path parameter, named `memory_store_id`. The value deserves a check before sending, since deleting a store is irreversible and takes its memories and memory versions with it.